Letting Claude operate a desktop with `computer_toolset_20260801` takes a single toolset entry in `tools` and a driver, the code that carries out the model's calls on a desktop. Under this toolset, `screenshot`, `left_click`, `type` and the remaining actions are separate tools that the model calls individually. Anthropic's minimal demonstration of this arrangement over VNC is written in Python and TypeScript. It is called the Computer Toolset Quickstart, and it sits in `computer-toolset` within the anthropics/claude-quickstarts repository on GitHub.